Jamf's Facilities Director used Claude to create a dashboard that revealed office patterns at each company location, providing context for data-driven facilities decisions. Anthropic's case study notes that she built it on her own, with no technical assistance, and calls it the kind of one-off analytical tool that would never have cleared an engineering backlog. Melissa Dunham, Senior Director of Information Technology at Jamf, said, "Bespoke dashboard building for a specific question was impossible before."